Dates are absent from Claude Code's transcript viewer when a custom time pattern such as `"%H:%M"` is in use, because the viewer treats the pattern as the whole timestamp. To see something like `2026-09-01 18:05`, include date directives in the strftime pattern that you give to the `timeFormat` key in a settings file. The turn duration message picks up the same date-and-time form. The key works in Claude Code v2.1.257 and later.

```json
{
  "timeFormat": "%Y-%m-%d %H:%M"
}
```